Who on a team can turn on tracing for Claude requests? No permission is needed for the OpenTelemetry option configured in code with the Anthropic SDK, which is SDK tracing. The picture changes once the Claude API is to produce traces: that option, API tracing, calls for the Admin permission. Pairing it with SDK tracing does not lift the requirement, since using both together also needs Admin.